Agencies that must respond to inspector general (IG) or authorization to operate (ATO) requests can do so without moving sensitive material, Anthropic says, because the usage exports they draw on hold nothing except metering data. Documentation supporting the agency's ATO process goes to security teams and authorizing officials as well. These provisions are part of Claude for Government as announced on July 7, 2026.